**Which tag value does moved usage get?**

The value comes from the new project as of the time that the usage occurred. This rule in Claude Platform's beta Usage and Cost Analytics API (header `analytics-usage-cost-2026-08-24`) covers usage from before December 15, 2026 (UTC) that originally had no project. Such usage can be listed under whichever project its session had at the last calculation of the data. If that project has a `chan_` ID, the usage sits in the rows with no project, since listing under a project requires an ID beginning with `claude_proj_`.